A solar installer's Claude tool reads roof photos and a utility PDF, then produces a savings plot and an HTML proposal. The engineer responsible for its eval has set aside two days to build a gallery showing all of these files.

With the claude-api skill's full eval viewer, that work is unnecessary. The viewer has prebuilt rendering for input PDFs and images, computer-use screenshots, generated HTML, SVG and plots, and files the model wrote. The runner only fills the attachment slot: inputs go in `attachments` on the `results.jsonl` row, and outputs go in `attachments` on the trace turn that produced them.

```json
{"role":"assistant","content":"...","attachments":[{"kind":"html","ref":"baseline/out/case_3.html"}]}
```

This applies to the full viewer, `build-report.mjs`, which is not extracted with the skill and is usually absent. The lite report renders none of these files and links the trace instead.